**Q: Surely my server has to download and parse each document to find its Purview label? I was about to write a parser.**

You can skip the parser. In a file check, the beta Inference hooks feature for Claude Enterprise that screens covered uploads on claude.ai, Anthropic reads the file's sensitivity labels itself. It places them in the file frame, which is the request sent to your AI security server. Your security team can therefore check Microsoft Purview sensitivity labels (MIP labels) without inspecting the full file.

The frame holds the whole file only if the **Send file content** setting is on. With that setting off, your server still receives the file's metadata and labels and can allow or deny the upload based on them.